`model`, `max_tokens`, `output_config` and `messages` are the four arguments that define the Messages API request in Anthropic's Python ticket routing example. They select Claude Haiku 5.5, set a limit of 2048 tokens, choose `low` effort, and deliver the classification prompt as a single user message. The client and the model constant are defined once, outside the classification function.

```python
client = anthropic.Anthropic()
DEFAULT_MODEL = "claude-haiku-5-5"

# Inside the classification function:
message = client.messages.create(
    model=DEFAULT_MODEL,
    max_tokens=2048,
    output_config={"effort": "low"},
    messages=[{"role": "user", "content": classification_prompt}],
)
```